# Workshop lab: upgrade a price-checking agent to Claude Opus 5.6

**Starting point.** The agent was built for Claude Opus 4.6. It gathers prices over long runs, is made to post a status line after every three tool calls, and uses two beta features: context editing, which clears tool results, and compaction, in which the model writes a summary of the conversation.

**Task 1: give it webpages.** Claude Opus 5.6 supports the browser use tool for tasks inside webpages, a capability that arrives with a move from Claude Opus 4.7, 4.6, 4.5 or 4.1. List which steps of the price check happen within a page and could use it.

**Task 2: remove the status schedule.** On long agentic tasks, Claude Opus 5.6 writes progress updates itself. Delete the three-call rule and ask for progress updates in the prompt. The same advice covers agents written for Claude Opus 4.5 or 4.1.

**Task 3: protect the collected prices.** Run until context editing clears tool results, then ask for a price found early on. Claude 5.5 and earlier models were warned before such a clear, and Claude Opus 5.6 isn't. If the agent saved the price in time, for example with the memory tool, continue. Otherwise add the price-returning tool to the `exclude_tools` option.

**Task 4: make room for the summary.** The agent's `max_tokens` is 4,096. Compaction summaries from Claude Opus 5.6 are long, and a low limit can leave one cut off or missing. Pick the new value for requests that can compact:

| Effort | Lowest `max_tokens` to set |
|---|---|
| `xhigh` or `max` | 64,000 |
| Other levels | 16,000 |